A repo attached through `github_repository`, the GitHub session resource of Claude Managed Agents (beta), becomes a working copy that the agent can read, edit, commit to and push from. The agent performs its `git` operations by running them in the `bash` tool. The resource's reach stops at the filesystem and git, so generating a pull request is outside what it offers alone and also requires access to a GitHub MCP server.